CodeRabbit's planning system is an orchestration layer that runs in front of code generation. It coordinates multiple Claude models to analyze requirements and surface assumptions. The system then produces a structured execution plan, which defines what should be built and what constraints the result needs to satisfy. Anthropic described the design in its May 27, 2026 article about CodeRabbit, an AI code review platform.